No trace of a denied call on the session-level event stream doesn't prove that a subagent's tool calls all went through. In Claude Managed Agents (beta), the server can deny a subagent's call, hand it an error tool result, and let it continue running, all without cross-posting anything to the primary thread. This is the behavior under the `auto` permission policy. To find the denial, read the subagent's own thread stream.